Claude Platform's Set Workspace Rate Limits endpoint (`POST /v1/organizations/workspaces/{workspace_id}/rate_limits/{rate_limit_id}`, part of the Rate Limits API) accepts a different set of limiter types for each kind of group. A limiter type names the quantity being capped, and the group's `group.type` decides which ones you may send. For `model_group`, the choices are `requests_per_minute`, `input_tokens_per_minute`, `output_tokens_per_minute`, `input_tokens_per_minute_cache_aware`, `tokens_per_minute`, and `tokens_per_day`. A `web_search` group takes `tool_uses_per_second` and nothing else, and a `batch` group takes only `requests_per_minute`. The endpoint needs Admin API credentials and isn't available on Claude Platform on AWS.